Hundreds of Spotify engineers were requesting code changes in plain text, with no need to write abstract syntax tree (AST) scripts, at the time of Anthropic's case study. A one-off task goes through an internal Slack bot, which sets the work running in the background. A large-scale migration starts from a prompt kept under version control in Git and is rolled out across repositories by Spotify's internal orchestration. Either route ends at the same place: Spotify's background coding agent, running Claude Code.